**Telling start-up failures apart**

Dmitri is on call for a fleet of build machines that launch coding agents. When a launch dies early, his alert says only that it failed to start, and he searches error text to guess why.

The Claude Agent SDK for TypeScript names the cause in `startup_failure_reason`. Three values were added across releases:

- `sandbox_required_unavailable` (0.3.314) appears in the result that Claude Code writes when a required sandbox cannot run.
- `initialize_not_first` (0.3.317) covers a `--await-initialize` launch whose first stdin line is not the initialize request.
- `config_file_invalid` (0.3.318) is reported when a configuration file read at startup isn't valid JSON.

Dmitri can route alerts on these values: one points to the sandbox, one to the launcher's input order and one to a broken file. Version 0.3.325 added `invalid_config_file` to the `config_file_invalid` result, with the broken file's path and its backup's path as fields.